Lena, a research software engineer, wrote a one-line instruction for a helper that summarizes test logs in Claude Code. She assumed it would inherit the built-in instructions that shape her main conversation, and she is unsure what it actually starts with.

Her helper is a subagent defined in a subagent file. Claude Code gives it the file's Markdown body as its system prompt, plus basic environment details like the working directory. It does not receive the Claude Code system prompt.

Guidance that Lena expects from that prompt therefore has to be written into the body, the text after the closing `---` of the YAML frontmatter:

```markdown
---
name: log-summarizer
description: Summarizes test logs after a test run
---

You summarize test logs. List each failing test, quote its error
message, and keep the summary short.
```